**Billable code execution features and linked billing**

Billable code execution features can't be used in a Claude API request that bills a linked customer. In Claude Platform linked billing (beta), that combination returns a 400 `invalid_request_error` with no error code. Send the request as your app's operator service account, billed to you. That fix doesn't work for an organization that Anthropic has limited to billing customers, because such an organization can't pay for requests itself.